**Slow attach after updates, and clearing out finished sessions**

*Two gripes with background agents in Claude Code: attaching to one right after an update used to take forever, and I couldn't get finished sessions to go away for good. Has either been addressed?*

Both were, in Claude Code 2.1.206 on July 9, 2026. The delay came from a slow stale-session upgrade that ran at the moment you attached. That release moved the work earlier, so background agents upgrade to the new version in the background right after Claude Code updates. For cleanup, Ctrl+X in the agents view was changed to remove a completed session permanently. The same release stopped sessions from rendering twice and made deleted background jobs stay deleted.